**I manage a team but I can't write code. I assume the Claude Academy course on human-agent teams is for developers, so should I send an engineer in my place?**

You can take it yourself, since the course requires no technical background. "Building Effective Human Agent Teams (Beta)" on Claude Academy is aimed at team leads and innovators, so a manager fits its intended audience. What matters is where your organization stands: the course is designed for people whose organizations already use AI in single-player mode, asking it to help complete tasks like an assistant, and who want to make the jump to multiplayer AI, which means building a team of humans and agents.